High-growth companies looking for technology consulting and software development across the full lifecycle are the stated market of 3Pillar Global, a Select firm on the Claude marketplace's Service partners page. Another Select entry promises intelligence systems that fit into current workflows, learn from a customer's decisions and "get smarter with every business cycle"; that claim is made by A.Team.